Which revision of an agent does a new Claude Managed Agents session start from when the request names none? It gets the latest one at session-creation time, whether the agent is passed as a bare string ID, as an object of type `agent`, or as an object of type `agent_with_overrides` (the per-session override form). A developer comparing two models against an older, known-good configuration needs a fixed base instead, so that inherited fields come from that revision. Adding an integer `version` to the `agent_with_overrides` object does this: the overrides are layered over exactly that agent version.